Claude Platform on AWS typically receives features on the same day as the first-party Claude API, although some feature limitations apply. Amazon Bedrock keeps its own timing. Both of its endpoints for Claude, `bedrock-mantle` and `bedrock-runtime`, follow the Amazon Bedrock release schedule for feature availability.